Tomás is planning a surprise retirement party in a private Slack channel with four colleagues. He added the assistant there to help with the guest list. Later, from the public #office channel, he asks it to pull the venue options they discussed privately, and it can't.

That is how Claude Tag, Claude working in a Slack workspace, treats private spaces. It reads private channels and DMs only from inside them. Adding Claude to a private channel lets it work in that channel, but the channel's contents stay unreadable from every other channel and from any DM, even though Claude is a member.

To get the venue list, Tomás goes back to the private channel and asks there:

```text
@Claude list the venue options we discussed in this channel.
```